SEP-1024 (created 2025-07-22) states its security controls with the keyword MUST, which makes them mandatory within the proposal's scope. That scope is Model Context Protocol (MCP) clients that support one-click configuration of local MCP servers. The controls apply at a specific moment: before the client executes any command to install or configure a local MCP server. Because SEP-1024 is a Final, historical record, implementers should check the current MCP specification and changelog for authoritative requirements.